**Beta status of Claude Managed Agents memory stores**

Memory stores were part of the Claude Managed Agents public beta when the Claude Cookbook guide "Build agents that remember your users" was published on April 24, 2026. The guide warned that the API may change before general availability. Requests to the feature require an `anthropic-beta` header. In the Anthropic Python SDK, every method under `client.beta` adds that header automatically, including the memory store methods under `client.beta.memory_stores`, so Python code that uses those methods doesn't have to set it by hand.